Kwame, a QA engineer, is writing the test plan for an update to a page that runs Zoom diagnostics. His draft has a single case: open the page in one browser and let the check run to the end. He wonders whether that is enough.

According to the safe upgrade checklist for the Zoom Probe SDK, it is not. The checklist belongs to the partner-built Zoom plugin in Anthropic's knowledge-work-plugins repository, and two of its items widen his plan. One says, "Validate all renderer targets in your browser matrix", so every renderer target is tested across the set of browsers his team covers. The other says, "Validate both full diagnostic completion and early stop path." Kwame's draft covers only full completion in one browser, so he adds the remaining renderer targets and browsers, plus cases where the diagnostic is stopped early.